**Finding token and web search counts in the legacy usage report**

Input tokens show up in three places in the Claude API's legacy usage report. Those processed uncached are in `uncached_input_tokens`, those read from the cache are in `cache_read_input_tokens`, and those used for cache creation are in the `cache_creation` object. Generated tokens are counted in `output_tokens`. The number of web search requests, a server-side tool metric, is `web_search_requests` inside `server_tool_use`. All of these fields belong to the items in each time bucket's `results` array in Get Messages Usage Report (`GET /v1/organizations/usage_report/messages`). New builds should target `GET /v1/organizations/analytics/usage` instead.